**Where the raw data memory mode and speaker test file are set**

Video, share and audio each get their own raw data memory mode in the Zoom Video SDK for Windows, through `videoRawDataMemoryMode`, `shareRawDataMemoryMode` and `audioRawDataMemoryMode`, all of type `ZoomVideoSDKRawDataMemoryMode`. Indirect raw data access is a boolean called `enableIndirectRawdata`. The speaker test file path sits one level down, reached through the `extendParams` pointer. As the partner-built Zoom plugin's reference in Anthropic's knowledge-work-plugins repository shows, the containing structure is `ZoomVideoSDKInitParams`, and the pointer's target is:

```cpp
struct ZoomVideoSDKExtendParams {
    const zchar_t* speakerTestFilePath;
    // Additional extended parameters
};
```